# Questions about plugins in Agent SDK sessions

**How does an Agent SDK session load a plugin that isn't installed?**
Through the SDK's `plugins` option. It is the counterpart of the Claude Code command-line flag `--plugin-dir`, which loads a plugin for one session without installing it. On the command line that flag looks like this:

```bash
claude --plugin-dir ./my-plugin
```

**Can plugin changes be picked up without restarting?**
Yes. `/reload-plugins` applies pending changes to the running session, meaning plugins that were installed, updated, enabled, disabled, or edited on disk after the session began. An Agent SDK session has no interactive terminal, and the command runs in such sessions with Claude Code v2.1.260 or later. The desktop app and non-interactive mode with `-p` fall under the same version requirement.

**Why is a plugin's new MCP server missing after the reload?**
In a session without an interactive terminal, a reload leaves plugin MCP server connections alone: it doesn't connect new servers or disconnect removed ones. The change takes effect in the next session. The reload's summary line also omits the plugin MCP server count in these sessions.

**Can the reload be triggered from Slack or Remote Control?**
No. In these sessions the command runs only when you type it into the session yourself. Sent over Remote Control or relayed from Slack, it reloads nothing and returns this reply:

```text
/reload-plugins isn't available over a remote connection in this session.
```